**Review notes on a change plan: modernizing a Claude integration**

The proposal under review makes four changes to a service that uses the Claude SDKs. Comments follow each item.

**Item 1: "Switch from `bedrock-runtime` to Claude in Amazon Bedrock and keep the client class."**
The class cannot stay. `AnthropicBedrock` belongs to the legacy `bedrock-runtime` integration, while Claude in Amazon Bedrock is called through `AnthropicBedrockMantle`. Please also verify the model IDs, which start with `anthropic.` on Claude in Amazon Bedrock. Record whether the service currently uses a global or a regional endpoint, since the legacy integration provides both kinds. That integration also leaves certain features unsupported, so note any workarounds written for that reason.

**Item 2: "Work out by testing what to change in our `files-api-2025-04-14` code."**
Trial and error is unnecessary here. The Claude Files API documents migration steps for code built against `files-api-2025-04-14`. Link them in the ticket and follow them.

**Item 3: "Decide how uploaded files expire."**
The Files API, which handles upload, download and references to files in messages, controls expiration with `expires_in_seconds`. State the intended value in the plan.

**Item 4: "Move finance scripts off the legacy reports with the same credentials."**
Do not assume the credentials carry over. For Claude Platform's Usage and Cost Analytics API they are specified per organization type and platform, so check the entry that matches us. Use the published migration table from the legacy reports to guide the port.